Chat bubbles in a Ruby plant-care app sit on the left or the right depending on who spoke. After the developer installs Ruby SDK v2 (API version `2026-10-21`), every bubble lands on the same side. The view collects the speakers with hash-style access:

```ruby
roles = typed.map { _1[:role] }
```

Here `typed` holds message objects built with `.new`. In v2 each one is an instance of a class for its role, such as `Anthropic::UserMessageParam`. For these instances `message[:role]` is `nil`, and the result of `to_h` has no `:role` key either. The reader method `message.role` still returns the role, so the view should call that:

```ruby
roles = typed.map(&:role)
```

Any code that reads the speaker from the output of `to_h` needs the same correction. Messages written as plain hashes do not change.